Two questions reach a systems administrator who is preparing a Claude Code rollout: which websites and servers will commands be able to contact, and how long will records of sessions stay on each laptop?

For the HIPAA settings example in the anthropics/claude-code repository, both answers lie in `settings-hipaa.json`, which is deployed under the name `managed-settings.json`. With that file in place, commands that run inside the Claude Code sandbox reach only the hosts the organization lists. That list is `sandbox.network.allowedDomains`.

Local session data has a retention period of 30 days in the file as shipped. The key that controls it is `cleanupPeriodDays`, and the pre-deployment steps tell the organization to set it to its own retention period. The README's optional tightening changes suggest a lower value, for example `7`. The files are a sample, so the administrator's organization decides what suits its environment.